**Review Notes: A Claude Code Prompt That Skips Context and Planning**

*Submitted prompt, sent as the opening request for a new feature:*

```
> Add a tool that converts documents to markdown
```

**Comment 1: too little to multiply.** Claude Code works best as an effort multiplier, meaning that more context and structure from you produce better results. This prompt names no files, no requirements and no way to judge success.

**Comment 2: three steps are collapsed into one.** The recommended workflow is to feed context into Claude, tell it to plan a solution, and then ask it to implement that solution. A rewrite sends three separate messages:

```
> Read the math.py and document.py files

> Plan to implement document_path_to_markdown tool:
1. Create a function that:
- Takes a file path parameter
- Returns markdown string
2. Add appropriate documentation
3. Register the tool with MCP server
4. Add tests

> Implement the plan
```

The MCP server in item 3 is the project's Model Context Protocol server, where the new tool gets registered. After the last message, Claude creates the function, updates the files that need changing, writes tests, and runs the test suite as a check.

**Comment 3: consider going test-first.** A test-driven variant starts with the same file reading and then changes the order of the work. Claude brainstorms test cases that would validate the feature, you select the most relevant ones, and Claude writes them. Only then do you ask for code that passes, and Claude keeps revising until every test does. The code from this route is often more robust, since passing tests serve as clear success criteria.